A controller at a fabrication company has heard that someone outside the software maker built an add-on for reaching the company's business system. He is tempted to install it if Claude mentions it during setup.

The Claude for Manufacturing plugin anticipates this in the connector options step of its `onboarding` skill. When the search for a vendor-published MCP server turns up a third-party or community server, the step tells Claude to report it by name and to label it "unofficial, not recommended". The reason for naming it is so that nobody installs it thinking it was checked. The same step never recommends a third-party server, so the controller would see the server listed with that warning attached, separate from anything accepted from the vendor's own domain or documentation.